`examples/custom-false-positive-filtering.txt` is a file in the GitHub repository anthropics/claude-code-security-review. It is a complete example of custom false positive filtering instructions for the Claude Code Security Reviewer Action, tailored to a modern cloud-native application. Such instructions are the criteria an organization gives the action, through the `false-positive-filtering-instructions` input, for filtering out findings that are not real vulnerabilities.